`client.Organization.Federation.Issuers` and `client.Organization.Federation.Rules` are how the C# and Go SDKs reach Workload Identity Federation (WIF) issuers and rules in the Claude Admin API. An issuer registers an OIDC identity provider, and a rule binds an issuer to a service account. The equivalents elsewhere are:

| Language | Issuers | Rules |
| --- | --- | --- |
| Java, Rust | `client.organization().federation().issuers()` | `client.organization().federation().rules()` |
| PHP | `$client->organization->federation->issuers` | `$client->organization->federation->rules` |

These endpoints authenticate with an `org:admin` OAuth access token.